**Q: I was poking around the Claude Agent SDK for Python repo and noticed an agent file tucked under `.claude/agents`. Is that some production agent I'm meant to use?**

It is a test fixture. The GitHub repository anthropics/claude-agent-sdk-python includes an agent definition file at `.claude/agents/test-agent.md`, and that file defines an agent named `test-agent`. Its own description field states its purpose:

```markdown
name: test-agent
description: A simple test agent for SDK testing
```

So `test-agent` is there for testing the SDK. The instructions in the file match that purpose, since they begin with "You are a simple test agent."